A colleague passed Renzo, a robotics engineer, a Claude desktop app installer file on a USB stick. On his arm64 Ubuntu machine, apt refused it with unmet dependencies, and every missing item read `not installable` with `:amd64` on the end.

That pattern has a specific meaning for Claude Desktop on Linux (beta). When all the missing dependencies show `not installable` with an `:amd64` or `:arm64` suffix, the `.deb` was built for a different processor architecture than the machine has. Renzo can check what his system needs:

```bash
dpkg --print-architecture
```

He then downloads the Claude Desktop `.deb` that matches the output. The other option is to install from Anthropic's apt repository, which chooses the package for his architecture on its own.